`claude rm <id>` in Claude Code can report `files that weren't checked against a repository` for a background session's worktree directory. After copying out what you need, you can always remove the directory yourself and run `claude rm <id>` again. That is the only route when a `WorktreeCreate` hook manages the directory and you have no `WorktreeRemove` hook. Pressing `Ctrl+X` twice on the row in agent view (research preview) is the alternative elsewhere: with no `WorktreeCreate` hook managing the directory it discards the files, and with both hooks it tries removal through your `WorktreeRemove` hook.